`worksheet_group_a`, `worksheet_group_b` and `worksheet_group_c` are the ids of the three student worksheet documents defined in the math reference file of Anthropic's `k12-lesson-differentiation` skill, kept in the GitHub repository anthropics/k12-teacher-skills. Group A corresponds to the Below tier, Group B to the At tier and Group C to the Above tier. The file instructs Claude to keep teacher notes, look-fors and rationale out of all three, so each worksheet holds student-facing content only.